The mobile host operations app is a scenario in the React Native Meeting SDK reference of the partner-built Zoom plugin, which lives in Anthropic's knowledge-work-plugins GitHub repository. Its user is an authenticated operator who starts scheduled sessions from a mobile device. The backend's job is to retrieve the host ZAK via Zoom APIs, and the app's job is to call `startMeeting` with `zoomAccessToken`.